An attorney defending an employer notices that the plaintiff went straight to court without finishing an agency process first. Whether that matters is her opening question. Anthropic's claude-for-legal repository has a template for this in the claim-chart skill of its litigation-legal plugin: the affirmative defense of failure to exhaust administrative remedies. Its three baseline elements are that a statute or regulation requires administrative exhaustion, that the plaintiff did not complete the required administrative process, and that no recognized exception, such as futility or irreparable harm, applies. Skipping the agency is thus only one of three points. The attorney locates the statute or regulation imposing the requirement, documents where the plaintiff stopped, and considers the exceptions. She treats the template as a baseline and lets the controlling pattern jury instruction or statute decide the final list.